Priya maintains an open-source library that wraps Model Context Protocol (MCP) servers. Some users connect over `stdio` and others over `http`, and she worries that she will end up with two code paths that follow different rules and need separate documentation.

SEP-2575, "Make MCP Stateless," speaks to this concern. It is a Standards Track proposal created on 2025-06-18 that has reached Final status. It calls for its stateless principles, under which each request is self-contained, to apply consistently across every transport. With `stdio` and `http` kept in sync, developers learn the core protocol semantics once, transport-agnostic libraries like Priya's are easier to build, and the protocol does not fragment into transports that behave in fundamentally different ways.

Priya can design one shared core on that basis. The SEP is a historical record of the accepted design, so she takes exact requirements from the current MCP specification and its changelog.